**From last answer to first task: the end of a litigation-legal setup**

In the litigation-legal plugin (GitHub repository anthropics/claude-for-legal), the `cold-start-interview` skill sets out what Claude does once the setup questions are over. The result is the practice profile, a record of the user's practice.

**Step 1: Surface the gaps.** Before writing anything, Claude summarizes what it captured and lists the gaps: skipped sections, placeholders left blank, and questions the user put off. It names the most important gap and explains why it matters. Writing does not begin until the user answers. The user can fill the gaps now, or later through `/litigation-legal:cold-start-interview --redo` or by editing the plugin config directly.

**Step 2: Write the profile.** The template at `${CLAUDE_PLUGIN_ROOT}/CLAUDE.md` supplies the scaffold. Captured sections are filled, skipped ones keep `[PLACEHOLDER]`, the footer gets a date, and the file goes to the plugin config.

**Step 3: Flag thin input.** Seed documents are the exemplars, such as letters and briefs, that the user shares during the interview. With fewer than 10 of them, the profile carries a `> LIMITED DATA` note at the top, under the written-on date.

**Step 4: Offer the capability list.** Claude asks, "Want to see what I can help with?" and on a yes shows a specific list of what the plugin does best. The step is skipped if the user already named a concrete first task during the interview.

**Step 5: Close by role.** In-house and solo users are invited to run `/litigation-legal:matter-intake` on their most live matter, and in-house users also hear that every matter intake will read from the profile. A firm associate is asked to check the captured pivot fact, the fact the case turns on, and to name the next deadline as the starting point.